**Q: Does the cache marker have to be repositioned by hand on each new turn of a Claude conversation? That's how my old wrapper does it.**

No. The Claude Messages API offers automatic caching, which handles the repositioning. Add one `cache_control` field at the top level of the request. The system places the cache breakpoint (the point up to which the prompt prefix is cached) on the last cacheable block and moves it forward as the conversation grows. In the Python SDK, with a `client` created by `anthropic.Anthropic()`:

```python
response = client.messages.create(
    model="claude-opus-5-6",
    max_tokens=1024,
    cache_control={"type": "ephemeral"},
    messages=[
        {"role": "user", "content": "Help me plan a trip to Lisbon."},
        {"role": "assistant", "content": "Happy to. How many days?"},
        {"role": "user", "content": "Four."},
    ],
)
```

Automatic caching is best for multi-turn conversations where you want the growing message history cached for you.